Two kinds of text come out of a Claude Messages API stream with summarized thinking, and they live in different attributes: `delta.thinking` for the summary and `delta.text` for the reply. A Python SDK script that prints both as they arrive has to tell them apart.

```python
client = anthropic.Anthropic()

with client.messages.stream(
    model="claude-opus-5-6",
    max_tokens=20000,
    thinking={"type": "adaptive", "display": "summarized"},
    messages=[{"role": "user", "content": "Plan a no-downtime move of a 2 TB orders table."}],
) as stream:
    for event in stream:
        if event.type == "content_block_delta":
            delta = event.delta
            match delta.type:
                case "thinking_delta":
                    print(delta.thinking, end="", flush=True)
                case "text_delta":
                    print(delta.text, end="", flush=True)
```

Claude Opus 5.6 sends its summary after reasoning ends, so output begins after a pause. The technique is iterating over the stream itself and matching `delta.type`.